The home-made throttle in a crossword-clue generator counts a Claude API call only when text comes back. Calls that return nothing are treated as free, and yet the service keeps hitting 429 rate limit errors sooner than its counter predicts.

Some of those blank responses can be refusals. When a safety classifier declines a request before any output, the response is a 200 with `stop_reason: "refusal"` and empty `content`. There is nothing to keep from it, but the request still counts against rate limits. The same holds for a request refused partway through, whose `content` has incomplete blocks to discard.

The throttle should therefore count refused requests along with answered ones. It should identify them by `stop_reason`, because `content` isn't the field for detecting a refusal. Rate limiting is separate from billing, and refusal pricing determines which refusals are billed.